**Stopping commands that outlive a Claude Code session's process**

Background shell commands and subagents carry over when the process of a Claude Code background session (agent view, research preview) stops or restarts. Deleting the session is how you stop ones that carried over. If you would rather have each process shut down the commands it started, so they aren't handed to the next process, give the value `1` to this variable:

```text
CLAUDE_CODE_DISABLE_BG_EXIT_HANDOFF=1
```